A member of a Team or Enterprise organization may look in claude.ai or the Claude desktop app and find no skills, the task-specific directories that Claude loads. Skills on these plans depend on two organization-level settings, and the remedy is a request to an Owner. On Enterprise, a person with custom roles also needs Code execution and file creation included in at least one role. The two settings the Owner turns on are Cloud code execution and file creation and the switch for plugins and skills, both under Policy in Organization settings.